A site reliability engineer at an online bookshop has a ticket that mentions one key by its ID. She wants her tooling to look that key up, and a colleague asks whether the lookup could also recover the key's secret, which he has misplaced.

The lookup is Retrieve API Key, an endpoint of Anthropic's Admin API:

```
GET /v1/organizations/api_keys/{api_key_id}
```

She puts the ID from the ticket in place of `{api_key_id}`, and the endpoint returns information about that single API key in her organization. The request requires an Admin API key, and the endpoint is intended for programmatic key management, which fits her tooling.

Her colleague's answer is no. Retrieve API Key never returns the key's secret value, so this call gives information about the key but cannot hand back the lost secret.